**I'm new to contract tracking. When Anthropic's vendor-check skill finds an agreement, what details does it give me about it?**

The vendor-check skill in Anthropic's Legal Productivity Plugin reports seven fields for each agreement it finds. Agreement Type names the kind of document, such as NDA, MSA, SOW, DPA, SLA or License Agreement. Status is Active, Expired, In Negotiation or Pending Signature. Effective Date is when the agreement started, and Expiration Date is when it expires or renews. Auto-Renewal is a yes or no, given with the renewal term and the notice period. Key Terms covers the liability cap, governing law and termination provisions. The last field, Amendments, lists any amendments or addenda on file.